Who decides how much a Claude model thinks separates two modes. When the model chooses the amount itself, with effort steering it, the mode is called adaptive thinking: it is always on for Claude Opus 5.6, Claude Fable 5.2 and Claude Sonnet 5.6, and supported without the always-on designation on Claude Haiku 5.5. When the budget is set manually through `budget_tokens`, the mode is called extended thinking, which belongs to earlier models and is what Claude Opus 4.5 uses.